To pull organization activity up to the newest day that has data, a caller sends no end date at all: the range then closes at the most recent available day + 1, and the last entry is that latest day. To stop earlier, the caller supplies a YYYY-MM-DD date in UTC, no later than today, and that day itself is excluded. The parameter is `ending_date` on the Claude API's beta Get Activity Summaries endpoint, `GET /v1/organizations/analytics/summaries` (Claude Enterprise plan, `read:analytics` scope).